The `matter-workspace` skill in Anthropic's commercial-legal plugin (claude-for-legal repository) begins with a configuration check. It tells Claude to read `~/.claude/plugins/config/claude-for-legal/commercial-legal/CLAUDE.md` and confirm that `## Matter workspaces` is populated. When `Enabled` is `✗`, the skill does not run. Claude is told not to raise an error, because the disabled state is the expected one for an in-house practice with one client. It is to explain this and suggest that anyone who works across multiple clients re-run `/commercial-legal:cold-start-interview --redo` and select a private-practice setting.